Countersignatory is a plugin listed in the Claude marketplace. It describes itself as an exchange where software buys a bounded human judgment at a published spot price. The intended user is an agent that has arrived at a step it should not take alone. The listing's examples are sending a refund, publishing a page and accepting a label. At such a step the agent can price the task, buy it, and receive an answer from a named human.